**Q: I'm new to the TRES Finance plugin for Claude Code. If I ask it to change a setting, I assume it looks up the existing value first so I can see what's changing. Have I got that right?**

Yes. The plugin's tres-settings-management skill has a ground rule called "Read Before Write". A mutation is a GraphQL operation that changes data, and before any mutation the skill tells Claude to ALWAYS fetch the current value of each setting being changed and show a clear before/after comparison.

Suppose you ask to switch `costBasisStrategy` to `FIFO`. Claude is instructed to query the current `costBasisStrategy` first and present that value next to the new one. The rule covers every mutation, for Organization Settings and Platform Settings alike.